**Collecting the calculation's results and assumptions**

After a successful calculator run, five kinds of information are pulled back in for protocol writing: the endpoint type, `n_per_arm` (participants per arm), `n_total` (overall sample size), the dropout-adjusted sample size, and the inputs behind them, namely `effect_size`, `std_dev` or `p1`/`p2`, alpha, power and dropout. Under Anthropic's clinical-trial-protocol skill in anthropics/healthcare, Claude gets these by reading `waypoints/02_sample_size_calculation.json`. That reading applies only when the script has completed without failing.